# Experimental extensions in the Model Context Protocol

An MCP extension is an optional addition to the Model Context Protocol specification that defines capabilities beyond the core protocol. SEP-2133, the MCP proposal on extensions created on 2025-01-21, set up a category for ideas that are not yet ready for formal review: experimental extensions. SEP-2133 has Final status and is kept as a record of the design as accepted, so the current specification and its changelog are the authority on present requirements.

Experimental extensions give Working Groups (WGs) and Interest Groups (IGs) an incubation pathway. A group can use one to discover needs, prototype ideas and collaborate on a concept before it submits a formal SEP. People from different companies can work together this way under neutral governance, with clear anti-trust protection and IP clarity.

The work lives in an experimental extension repository: a repository in the official modelcontextprotocol GitHub org whose name begins with `experimental-ext-`, such as `https://github.com/modelcontextprotocol/experimental-ext-interceptors`. Any maintainer MAY create one, either while the associated SEP is still a draft or before any SEP has been submitted.

Governance has two layers. Every experimental extension MUST be associated with a Working Group or Interest Group, and that group's maintainers run the repository day to day. The core maintainers keep oversight and are able to archive or remove the repository.

Two labeling rules keep experiments distinct from official extensions. The repository MUST clearly state that it is experimental and non-official, for example in its README. Any package published from the extension MUST carry a name that makes its experimental status clear.